**Q: One of my queries is tagged DEGENERATE in index.md. I figured a dedicated screening agent flags those and then sends them back to a worker. Is that how siege does it?**

No on both counts. The math-proof plugin's `/math-proof:siege` skill has no separate screening launch. The plan judge of the next round screens the previous wave's worker answers itself and writes `DIR/judge/screen_r{r}.md`, where DIR is the run directory and r is the round that was screened. At that next round's check step, each verdict, either " | OK" or " | DEGENERATE: …", is appended to the query's line in `DIR/index.md`. This is plain file handling, and nothing is re-run on a DEGENERATE verdict.